# Decision guide for admins of legacy Claude Enterprise plans

Start by checking the seat names in **Organization settings > Members**, since the right action depends on which legacy plan the organization has.

## If you see Chat and Chat + Claude Code

These seats differ in one respect: Chat + Claude Code includes Claude Code access in addition to everything in Chat.

*You add users with JIT or SCIM provisioning and want each to land on a particular seat type.* Use Advanced Group Mappings with JIT or SCIM. They provision users straight into the seat type you specify.

*You rely on the default assignment.* Each newly provisioned user automatically receives the highest seat type available, which is Chat + Claude Code if one is available.

*A provisioned user got the wrong seat.* Anyone with the Admin role or above can change it by hand on the Members page.

## If you see Standard and Premium

This is a seat-based plan, and it will move to the usage-based single Enterprise seat at the next contract renewal.

*You would rather not wait for renewal.* Ask your Anthropic Contact or Anthropic's Sales team about migrating sooner.

*The move is coming up.* Go to **Organization settings > Usage** beforehand and review the spend limits set for the organization, for groups and for individuals. Once you are on the single Enterprise seat, those limits apply to all usage rather than only to usage credits (the option that lets members work past their seat's limits), so users under a low limit can be blocked quickly.